**Rescaling Claude API coordinates to the original image**

Rescaling maps coordinates from a downscaled image back to the original. Clamp x and y to the resized width and height, then compute `x_original = x * original_width / resized_width`, and do the same for y. The resized dimensions must come from the limits of the model that was called. Claude 4.7 and later models use the high-resolution tier and other models use the standard tier, and the wrong tier silently shifts every coordinate. In Python:

```python
def to_original(x, y, original_width, original_height, resized_width, resized_height):
    x = min(max(x, 0), resized_width)
    y = min(max(y, 0), resized_height)
    return (x * original_width / resized_width,
            y * original_height / resized_height)
```